Henrik administers Claude Code for a shipping company on Amazon Bedrock. He pinned `us.anthropic.claude-opus-4-8`, put `claude-opus-4-8` on the list of permitted models, and assumed the Bedrock prefix would be ignored when the two were compared.

Claude Code's `availableModels` allowlist matches on a model alias such as `opus`, a version prefix such as `claude-opus-4-8`, or the full provider-form model ID. Provider-specific prefixes such as `us.anthropic.` are not stripped.

To allow one specific model, Henrik has two choices. He can map it through `modelOverrides`, the setting that ties Anthropic model IDs to provider strings, or he can list its full provider-form ID. For a pinned model, that entry is the value set in its `ANTHROPIC_DEFAULT_*_MODEL` variable, here `us.anthropic.claude-opus-4-8`.

The `[1m]` context suffix needs no special handling, because Claude Code strips it from both the allowlist entry and the requested model before matching.